Every AWS account begins with one STS capability switched off, and Claude Platform on AWS cannot serve requests without it. The reason lies in the gateway, which mints a JWT for Anthropic by making a server-side `sts:GetWebIdentityToken` call. With the capability still at its default, each request comes back with "Outbound web identity federation is disabled for your account", the setup error that users of the platform hit most. The missing capability is outbound web identity federation, and turning it on is a once-per-account task.